**Can I get written notes out of an interactive visual in Claude?**

*After dragging the slider in Claude's orbit visual for a while, the idea finally made sense to me. My study notes are mostly text, though, and I'd like to capture the insight in words before I forget it.*

Ask Claude to write up what clicked. Once you have worked through an inline visual, the diagram or interactive piece that Claude builds inside a chat answer, that request gets you a paragraph, which you can edit into your notes. For the orbit example, you might write: "Write up what clicked here about why speed and distance trade against each other."